**Exercise: file five bad outcomes from a Claude app eval**

A runner for an eval of a Claude-powered app labels every failed attempt with one of four failure classes: refusal, harness-or-serving error, timeout, or genuine failure. All four would look alike as zeros in a score column, yet each needs its own handling. The runner writes scored rows to `results.jsonl`, one slot per `(case, rep)` (a case and a repetition of it), and has an errors sidecar, `errors.jsonl`. Decide how to record each outcome.

1. The model declined the request, and the grader scored the response.
2. The API kept returning errors after the retries ran out.
3. The case was still running when its per-case wall-clock ceiling fired.
4. The app produced a complete answer that the grader marked wrong.
5. The case was graded as failing, the runner re-ran it, and the second attempt passed.

**Answers**

1. The class is refusal. This is a graded outcome, so the class is recorded in `grade` or in the row's `meta`.
2. The class is harness-or-serving error, and the sidecar is the place for it. The `(case, rep)` slot in `results.jsonl` must stay empty, or resume will never re-run the case.
3. The case is failed and logged as a timeout. It does not receive a score of zero.
4. The class is genuine failure. As another graded outcome, it carries its class in `grade` or `meta`.
5. Under the default, strict per-attempt scoring, the case counts as a fail. The eval's owner can deliberately choose otherwise. Either way, a runner that can re-run failed cases needs an explicit rule for which attempt's grade, transcript and usage land in the results.